An agent in self-hosted Claude Managed Agents can lose access to an OAuth-protected Model Context Protocol (MCP) server at the moment its access token expires. One cause is that the self-hosted server wasn't permitted to reach the token endpoint, so no refresh was possible. Prevent it by putting that endpoint's hostname, written exactly, into `mcp.allowed_hostnames`. Here `login.example.com` stands for the token endpoint's host:

```yaml
mcp:
  allowed_hostnames:
    - tools.example.com
    - login.example.com
```